An agent that must take screenshots, move the mouse and press keys on a desktop is built on the Messages API. That holds on the Claude API, Amazon Bedrock, Amazon Bedrock (bedrock-runtime), Claude Platform on AWS, both Google Cloud offerings and both Microsoft Foundry hosting options. The feature involved is the computer use tool, whose calls your application runs in an environment you control. Supported models and beta status vary by platform, but the listed API does not. Claude Managed Agents is not an alternative route, because computer use isn't available there.